Security work falls to whoever implements the Model Context Protocol (MCP), since the protocol opens paths to arbitrary data access and code execution without being able to enforce its own security principles. Considering privacy in feature design, following security best practices in integrations, applying appropriate data protections and access controls, documenting security implications clearly, and building robust flows for consent and authorization are all things implementors SHOULD do. The specification lists these five items as its implementation guidelines.